A QA analyst at a mobile game studio notices that a save-file bug fixed in spring has returned in the latest release. The automated checks cover little of the code, several pass or fail at random, and nothing verifies that the game and its server work together. She wants to put the pattern on the team's cleanup list with the right label.

Anthropic's Engineering plugin has a `tech-debt` skill, in the GitHub repository anthropics/knowledge-work-plugins, that calls this test debt. The skill names three examples: low coverage, flaky tests and missing integration tests. The risk it assigns is "Regressions ship," meaning that things which used to work break again and reach users.

All three examples appear in her studio. She records the thin coverage, the unreliable checks and the absent game-to-server tests as test debt, with the returning bug as evidence of the risk.